Three engineers at a music-lesson booking platform disagree about which Claude model should match students with teachers. One wants the fastest, one wants the cheapest, and one wants the best reasoning. The argument goes in circles because they never agreed on what the feature has to achieve.

The Choosing a model guide in the Claude Platform docs, at https://platform.claude.com/docs/en/about-claude/models/choosing-a-model, helps a developer establish criteria and then pick the right model for a use case. With criteria written down, the differences between models can be weighed. Claude Haiku 5.5 has the fastest comparative latency, with prices from $0.10 per million input tokens. Claude Sonnet 5.6 is fast, costs $2 per million input tokens and offers the best combination of speed and intelligence. Claude Opus 5.6 ($4) and Claude Fable 5.2 ($8) have moderate latency.